Teams that reach Claude through a cloud provider can usually measure a Messages API prompt ahead of time without checking whether their model qualifies. That holds on Microsoft Foundry, on Claude Models on Google Cloud in both its Google managed and Anthropic managed forms, on Claude Platform on AWS and on Amazon Bedrock, where token counting covers all models. The exception is Amazon Bedrock (bedrock-runtime), which is listed on its own and supports fewer models.